Requests in a customer survey builder are routed across several models: Claude Haiku 5.5 for quick edits, Claude Sonnet 5 for drafting and Claude Fable 5.1 for analysis. The team wants all three routes to gain or lose tools partway through a chat without losing the prompt cache.

Mid-conversation tool changes (beta) does this, but model support must be checked per route. The supported models are:

- Claude Opus 5, Claude Opus 5.6, Claude Opus 5.5, Claude Opus 4.8
- Claude Fable 5, Claude Fable 5.1, Claude Fable 5.2
- Claude Mythos 5, Claude Mythos 5.1, Claude Mythos 5.2
- Claude Sonnet 5.6, Claude Sonnet 5.5
- Claude Haiku 5.5

Claude Sonnet 5 is not supported. The quick-edit and analysis routes qualify as they are, while drafting would have to move to a listed model such as Claude Sonnet 5.5. Each request also needs the beta header `inline-tools-2026-09-15` or `mid-conversation-tool-changes-2026-07-01`.